An IT administrator at a shipping firm manages Claude in her company's Slack with Terraform. She wants to know which layer of settings decides how Claude replies in one workspace, and what the possible answers are.

The Anthropic Terraform provider, which is in public beta, answers this through the `anthropic_beta_claude_tag_slack_workspace` data source. Its read-only `sources` attribute names, for each setting, the settings level that the value in `settings` comes from. For `reply_mode`, `sources.reply_mode` has six nested members: `default`, `slack_channel`, `slack_default`, `slack_grid_channel`, `slack_parent_channel` and `slack_workspace`.

To see what applies once the organization's Slack defaults are taken into account, she sets `include_inherited` to `true`:

```hcl
data "anthropic_beta_claude_tag_slack_workspace" "ops" {
  find_one_by = {
    slack_workspace_id = "T0123ABCD"
  }
  include_inherited = true
}
```

She then reads `data.anthropic_beta_claude_tag_slack_workspace.ops.sources.reply_mode`.